**Record the old CA's fingerprint** opens the procedure for replacing a certificate authority (CA) that you supplied, with its key, to a Claude Enterprise MCP tunnel. You print the fingerprint and write it down. Two more steps precede any issuing: creating the new CA, and adding it to the tunnel together with an Owner (Owner or Primary Owner). Testing the tunnel with a tool call happens further on, when each install serves the new certificate.